**Q: What does google-docs-client-report do, and what does it work from?**

The google-docs-client-report skill builds concise performance reports in Google Docs. It belongs to Google Docs Skills - Automations.app, a plugin in the Claude marketplace made by Automations.app. The listing describes the skill in one line: "Build concise Google Docs performance reports from supplied metrics and evidence." The inputs are therefore metrics and evidence that are supplied to it, and the output is a concise performance report in Google Docs. Client reports are one of the areas that the plugin's 12 skills cover, alongside briefs, SOPs, templates and meeting notes.